**Q: I forward tool schemas from an MCP server to Claude Opus 5.6 and mark them strict. The SDK sanitises whatever the server sends, doesn't it?**

It doesn't remove non-standard keywords there. An MCP server's schema can include keywords that aren't part of JSON Schema, and the Claude SDKs leave them in place in strict tools (`strict: true`) and in raw schemas. On Claude Opus 5.6 and Claude Sonnet 5.6, one such keyword makes the request return a 400.

The same thing can come from your own code, through Pydantic's `json_schema_extra` in Python or Zod's `.meta()` in TypeScript. Inspect the schemas before forwarding them. Strip custom keys such as `x-order`, and convert OpenAPI's `nullable` to a JSON Schema form such as `"type": ["string", "null"]`.